Seeing `{}` where a chat's labels should be does not always mean that none were set. In the Claude Compliance API's chat listing, that empty result also appears when the chat has been deleted (`deleted_at` has a value), while it sits in a project, or when its tags aren't served. The field in question is `tags` on `GET /v1/compliance/apps/chats`, a key-to-value text map of the chat's own tags, with project tags excluded.